A payments operations lead at a construction business is taking over from a colleague who left, and he needs to review how transfers, schedules, sign-offs and automated rules were set up. Since the company runs its treasury on Atlar, he looks at what the Atlar connector for Claude exposes in this area. Six of its tools carry names that match his review:

- `query_credit_transfer_batches`
- `query_credit_transfer_templates`
- `query_payment_schedules`
- `query_approval_chains`
- `query_categorization_rules`
- `query_sweeping_rules`

Each name starts with `query_`, in line with the connector's stated purpose in the Claude marketplace, which is to let Claude query live Atlar data. According to the listing, those queries run under the same role-based permissions and audit trail as inside Atlar.